**Building a prompt at send time or including images (Python Agent SDK)**

A prompt that is put together at the moment of sending, or one that includes content blocks such as images, can be delivered as a stream of user message dicts instead of a plain string. In the Python Agent SDK you write an async generator that yields those dicts. `ClaudeSDKClient.query()` accepts such an async iterable alongside strings, so the call reads `await client.query(message_stream())`.

```python
async def message_stream():
    readings = {"Temperature": "25°C", "Humidity": "60%"}
    data = ", ".join(f"{name}: {value}" for name, value in readings.items())
    yield {
        "type": "user",
        "message": {
            "role": "user",
            "content": f"Analyze the following sensor data and describe any patterns you see: {data}",
        },
    }
```